**Using Claude where the work already happens**

People who spend their day in Excel, Word, PowerPoint, Outlook or Chrome can use Claude inside those apps, and people away from a desk can reach it on mobile. Engineers and developers, whose work takes place in a terminal and an editor, have a version of the same Claude shaped for those settings. That developer product is named Claude Code.